**`prompt_text` on the OpenTelemetry `user_prompt` event**

`prompt_text` is a copy of `prompt` that Claude Code 2.1.287 added to its OpenTelemetry `user_prompt` event. It exists for telemetry backends that nest dotted keys. Because it duplicates `prompt`, Anthropic's changelog says to drop or mask it wherever you drop or mask `prompt`. The entry references anthropics/claude-code#70763.